The worker-classification skill in Anthropic's employment-legal plugin states that classifying a worker can serve several legal purposes: federal payroll tax, FLSA (Fair Labor Standards Act) wage/hour, state wage/hour, unemployment insurance, workers' compensation and benefits eligibility. In its words, "Different purposes are often governed by different tests, and the answers can diverge." The skill therefore has Claude ask during intake which purposes the classification needs to serve, and tells it to run each purpose on its own track when researching the tests.